A robotics lab hosts its agent's environment on a server beside the test rigs. For a nightly job, the team wants three attachments: a memory store, a calibration file and the firmware's GitHub repository.

Only one of the three works with that setup. A Claude Managed Agents scheduled deployment, which creates a session each time its cron schedule fires, accepts different resources depending on the environment it targets:

- A self-hosted environment can have `memory_store` resources attached, and an SDK worker is required for this.
- `file` and `github_repository` resources need a cloud environment.

If the job depends on attaching the calibration file and the repository as resources, its `environment_id` has to point to a cloud environment. If the lab stays self-hosted, it attaches the memory store through the API or SDK, as the Console deployment form doesn't offer that option. The beta header is `managed-agents-2026-04-01`.